The ADITUS Evo connector, listed in the Claude marketplace as an MCP connector between AI assistants and the ADITUS Evo event platform, includes two deletion tools related to exhibitor recommendations. One removes a recommendation itself, and the other removes a matching configuration for exhibitor recommendations. Both work by ID, as their names show:

```
delete_exhibitor_recommendations_by_id
delete_exhibitor_recommendation_matching_configurations_by_id
```